The file-based method works in every Anthropic SDK language, which makes it the route to the Claude API for SPIFFE workloads outside Python and Go. Fetch the JWT-SVID (the workload's signed token) with the runtime's SPIFFE Workload API client or with `spire-agent api fetch jwt`, write it to a file, and set `ANTHROPIC_IDENTITY_TOKEN_FILE` to that path. The SDK rereads the file at every token exchange.

```bash
spire-agent api fetch jwt \
  -audience https://api.anthropic.com \
  -socketPath /run/spire/sockets/agent.sock \
  -output json \
 | jq -r '.[0].svids[0].svid' > /var/run/secrets/anthropic.com/token

export ANTHROPIC_IDENTITY_TOKEN_FILE=/var/run/secrets/anthropic.com/token
```